An app that needs live audio, video, transcript, chat, or screen share data while a Zoom meeting, webinar, Video SDK session, or Zoom Contact Center Voice interaction is under way can get it in real time through a Zoom data pipeline. The partner-built Zoom plugin for Claude documents this pipeline in its `zoom-rtms` skill. It is called Realtime Media Streams, or RTMS.